Your service calls the Claude API with its own HTTP code, and you want those calls to show up within the OpenTelemetry trace the service already records. With no Anthropic SDK involved, the link has to travel in the request headers. In Python, build the headers as a dict and pass it to `TraceContextTextMapPropagator().inject(headers)`, from `opentelemetry.trace.propagation.tracecontext`, while the span you care about is active. The call takes that span's trace context and adds one more entry to the dict: the `traceparent` header, which connects the request to your trace.